**We have two kinds of automated checks around our Claude API calls: schema tests on requests and responses, and alerts on token thresholds. Which ones does the Claude Haiku 5.5 tokenizer disturb?**

The token alerts. Moving from Claude Haiku 4.5 to Claude Haiku 5.5 brings a newer tokenizer, which changes how many tokens a text counts as (approximately 30 percent more, depending on content). Anything measured or budgeted in tokens shifts, so those thresholds need another look. The shape of requests and responses doesn't depend on the tokenizer, so it gives your schema tests nothing new to catch. Other Claude Haiku 5.5 changes are a separate matter: adaptive thinking is on by default, so a response can start with `thinking` blocks, and code should select content blocks by `type`, not position.